More than 500 million people in India use WhatsApp every day, and any of them can look up a court case there: find it, check its status, read its history, see when the next hearing is and download the orders. The service is a chatbot launched by the legal-tech nonprofit Adalat AI on the Claude API. Anthropic's case study calls it the first AI-powered national case information helpline in India.